**A teammate says raising the output limit to 64k on Claude is reckless. Our attempts keep getting truncated, though. Evidence either way?**

The measurements favor raising it. When attempts end with `stop_reason: max_tokens`, the response hit the output cap, and the fix is to set `max_tokens` to 64,000.

In Anthropic's internal tests, cost per solved task did not rise with that cap. It also covered nearly everything: only 7 of about 18,000 turns ran longer. Those results are directional rather than guaranteed, so compare cost per solved task on your own workload before and after the change.